Narration jobs for a museum's audio guides keep running in the background after the Python agent that started them has hit an error. The developer needs one way to tell all of them to quit.

Async tools on the Messages API let an application answer a slow call with `status: "running"` and send the outcome later, and the application, not the API, runs that work. Anthropic's Python loop shares a `threading.Event` with its slow tools and shuts down in `finally`:

```python
executor = futures.ThreadPoolExecutor()
stop = threading.Event()

try:
    run_loop()
finally:
    stop.set()
    executor.shutdown(wait=False, cancel_futures=True)
```

Here `run_loop` is the function that exchanges requests with Claude. Setting the event works only if the tools respond to it: each slow tool must stop when `stop` is set, and that includes any child processes it launched. Give each tool its own time limit as well, so that every call ends.